**Q: My Claude skill has a logo, a lookup table, some background docs, and a Python script. Where does each one go?**

Supporting files sit in folders beside `SKILL.md`, the skill's instruction file, and there are three:

- `references/` holds additional documentation Claude can read when needed, so your background docs go here.
- `assets/` is for templates, images, lookup tables, and schemas, which covers the logo and the table.
- `scripts/` takes executable code, such as your Python file.

An example layout:

```text
brand-guidelines/
├── SKILL.md
├── references/
│   └── voice-and-tone.md
├── assets/
│   └── slide-template.md
└── scripts/
    └── check_contrast.py
```

All three folders are optional; `SKILL.md` is the only required file. Mention each supporting file in `SKILL.md` at the step that uses it.